**CLAUDE.md as the context for a session**

CLAUDE.md is how you provide context to Claude Code, and context is often what separates a frustrating session from a productive one. The file is Markdown, sits in the project root and is read automatically when a session starts. Begin it with your stack, your preferences and your commands, then build from there as you go.